An integration that calls Claude Sonnet 5.5 through more than one platform has one availability check to make for each of them before planning how it handles invalidated reasoning. The behavior in question ties every `thinking` block to the `system` prompt, `tools` and messages that came before it, so rewriting those loses reasoning or fails the request. What must be verified per platform is the availability of the opt-in controls for preserved thinking.